**Briefing: how Rakuten employees reach their agents**

*Platform.* Rakuten built its workplace agents on Claude Managed Agents, a suite of composable APIs from Anthropic for building cloud-hosted agents and deploying them at scale. The details below come from Yusuke Kaji, General Manager of AI for Business at Rakuten, speaking in a Q&A with Anthropic.

*Deployment pace and scope.* Kaji said each specialist agent was deployed within a week. These agents managed long-running tasks in engineering, product, sales, marketing and finance, and they produced apps, proposal decks and spreadsheets in sandboxed environments.

*Entry points.* Rakuten connected the agents to Slack, Microsoft Teams and its own Kanban-style task system, in which users create tasks and assign them to agents. The workspace and the resulting artifacts were shared with colleagues. Because Managed Agents supports multiple environments, Kaji said, Rakuten could set up a separate workspace for each use case.

*Mobile and voice.* Rakuten supported mobile natively so that employees could speak to agents and assign tasks on the go. Kaji's reasoning was that information density tends to be sparse in written communication, while voice captures more detail about the problem to be solved. He tied this to Rakuten Mobile, the company's mobile communications business: "We democratized the telecom industry, and now, using this mobile network, we can democratize innovation with AI agents."